**Auto mode's "temporarily unavailable" message on Amazon Bedrock**

In Claude Code, this message names the model that auto mode uses to classify actions. On Amazon Bedrock, seeing it return on every retry is a reason to check whether your account can invoke the named model. The check depends on the kind of model:

- For standard Amazon Bedrock models, confirm that your IAM policy allows invoking it.
- For Mantle model IDs, contact your AWS account team.